**One header that stays the same across three platforms**

Moving a flagged-message lookup from `api.anthropic.com` to Claude Platform on AWS or to Google Cloud (Anthropic managed) means a new URL and a new way of authenticating. One line carries over in the curl samples for each platform, and it holds the date `2026-10-21`:

```bash
-H 'anthropic-version: 2026-10-21'
```

This is the `anthropic-version` header, which is optional for the request. The lookup itself is Get Review Item in the Claude API's beta Compliance API, reached at `GET /v1/compliance/review/items/{item_id}`.